The hidden risk that the permission form's account ID addresses is a browser tricked into logging in to the wrong account, with an emailed sign-in link for instance. In connector sign-up with Claude (beta), the form on your permission screen, where a person allows a client access, includes the ID of the account displayed. On submission, your server continues only if that ID matches the account logged in to this browser's session. A mismatch leads to your login page, or to the screen shown again for the logged-in account.